**Are the Platform Zero Data Retention terms mandatory for every platform, no exceptions?**

There are two situations in which you might not need them. One is that your company accepted zero data retention (ZDR) terms earlier. The other is that you have only non-promptable offerings. Neither is an automatic exemption, so if either describes you, ask your Anthropic account team before you continue in the Verification Portal. Accepting just to be safe has a downside, because accepting these terms too early can give ZDR to customers of yours who aren't eligible. Platforms that need Anthropic's eligibility list get it only after the company accepts the terms.